June 9, 2027 is the earliest retirement date that Anthropic gives for Claude Fable 5, so a team planning a migration away from the model can count on it not being retired before that day. The wording is "not sooner than," which sets a lower bound and does not fix an exact shutdown day. The status label that Claude Platform currently attaches to Claude Fable 5 is Active (legacy).